Event deltas in Claude Managed Agents (beta) use a wire format that intentionally differs from Messages API streaming. A previewed `agent.message` gets a single `event_start`, and only `event_delta` events follow it. The format has no start or stop events per content block and no stop event for the previewed event. Its delta type is `content_delta`, not `content_block_delta`. Accumulator code written for the Messages API therefore does not carry over unchanged.